The `pptx` skill in Anthropic's anthropics/skills GitHub repository tells Claude not to ship text that overflows its shape; the options are a smaller font, splitting across slides, or a larger container. Shrinking has a limit in a deck Claude creates: body text stays at 14pt or above and captions at 10pt or above. Once that floor is reached, Claude should cut words, enlarge the container or split the slide. When editing an existing deck or template, it matches that file's sizes.